# The Zoom Plugin's WebSockets Preflight Runbook

The Zoom plugin is a partner-built Claude plugin for planning, building, and debugging Zoom integrations, kept in the anthropics/knowledge-work-plugins repository on GitHub. Among its files is the "WebSockets 5-Minute Preflight Runbook", at `skills/websockets/RUNBOOK.md`. Developers are meant to work through it before deep debugging, because it catches common Zoom WebSockets failures quickly. The document calls itself an operational convention that is recommended, and it states that it is not a required skill file. The standard entrypoint for an agent skill is `SKILL.md`.

Five checks form the core of the runbook, and they come in this order:

1. OAuth token generation
2. Subscription configuration
3. Connection URL and auth
4. Runtime reliability
5. Event processing semantics

Three further parts follow: quick probes, a fast decision tree, and a guardrail on choosing between WebSockets and webhooks.

The second and third checks concern the link between Zoom's configuration and the client. The event subscription has to be created with the WebSockets delivery type, and the event types the application needs must be both selected and saved. On the client side, the connection should use the exact WebSocket URL found in the Zoom subscription config, with the access token attached as the protocol or headers require.

The quick probes are three short tests of a running integration. First, the access token request succeeds and returns JSON. Second, the WebSocket connects and receives at least one subscribed event. Third, the reconnect path works after the connection has been forcibly dropped.